On her first day, Beatriz picks the team's ready-made server connection on a brand-new laptop, and it fails. A colleague who has used that server for months picks the same entry and is connected without a question.

The entry comes from `sshConfigs`, the managed list of SSH connections that Claude Desktop on 3P (third-party) offers in the environment menu of Code, its coding surface. For a connection from this list, the app does not first ask the user to confirm the host. SSH's own host-key checks still apply, however. A first connection to a host missing from the user's `known_hosts` may ask the user or fail, so Beatriz should check whether the server is in her `known_hosts`.

Her company also has `disableDesktopLocalSessions` on, which turns off local Code sessions. New sessions then default to the first SSH connection in her list, which can be one from `sshConfigs`.